All members of a workspace get access to a custom Skill once someone uploads it to the Claude API. Claude Code draws its lines differently. There, a Skill kept in `~/.claude/skills/` is personal, one kept in `.claude/skills/` is tied to the project, and Claude Code plugins give another way to pass Skills to other people. These per-surface differences in who can reach a Skill are what Agent Skills calls sharing scope.